**What does the tool runner in Claude's SDK actually take off my plate?**

Three jobs. The tool runner is an SDK abstraction for tool use, and it automatically handles:

1. The agentic loop, which is the cycle of receiving Claude's tool calls, running them, and returning the results.
2. Error wrapping for your tools.
3. Type safety.

Compare the manual route on the Messages API. You watch for a `stop_reason` of `tool_use`, run each `tool_use` block, and send back one `tool_result` per call, matched by `tool_use_id`. All of those results go in one user message, with `is_error: true` on calls that failed or were skipped. If you'd rather not maintain that loop and its error handling yourself, the tool runner is the feature to use.